A developer building a recipe-planning app notices that Claude occasionally declines a request, and she wants to know what her code will receive, whether another model can step in, and what limits apply. Her notes so far are guesses copied from logs.

Claude Platform has a lookup resource for these questions, the "Refusals and fallback reference". It covers the fields, rules, and limits of three related topics: refusals, fallback, and fallback credit. A refusal is the declined response, fallback lets another model take over the refused request, and fallback credit is redeemed with a credit token on a retry. For an explanation of what refusals and fallback are and how to handle them, she reads "Refusals and fallback". She turns to the reference when she needs an exact field or rule.